**Which comes first, the pause or the kill?**

A restaurant-supply marketplace has an agent that reprices listings, and one of its tool calls is running a script that nobody trusts. The operator's instinct is to kill the container at once and deal with the agent afterward.

On self-hosted Claude Managed Agents, the order should be the reverse. Pause the session's own agent first, and stop the sandbox by hand second. If the agent isn't paused, a new sandbox can repeat the tool call, so the untrusted script can run again right after the operator ended it.

Take care to pause the right agent. It is the one that the session itself belongs to, and that agent can be a coordinator. Once it's paused, continue with stopping the sandbox, force-stopping the session's work item (its entry in the environment's queue), and replacing credentials.